**What a single average conceals**

One eval score can blend outcomes that say very different things about a Claude-powered app. A model that refuses for safety reasons has not shown a lack of ability, and a run terminated by the eval harness shows neither a refusal nor a lack of ability. So zeros from refusals should be reported apart from zeros from capability misses when tuning against the eval. To make that possible, the loop tags each attempt as a refusal, a harness-or-serving error, a timeout, or a genuine failure. That tag is the attempt's failure class.